**Q: Our firm has a patchwork of vendors, and I've been burned by tools that only talk to half of them. What can Anthropic's Claude for Financial Advisors plugin actually hook into?**

The plugin connects to custodian, portfolio, planning and CRM (customer relationship management) systems. Anthropic lists eleven of them: Addepar, BlackRock, Charles Schwab, Envestnet, iCapital, Orion, SS&C Black Diamond, Vanguard, Wealthbox, Wealth.com and Zocks. Claude for Financial Advisors also works with Microsoft 365, Salesforce, Docusign and Box. Anthropic says its directory of connectors keeps growing. If your custodian or CRM is missing from the list, the company asks you to let it know which platforms matter most to your practice.